Reviewing every skill and plugin before members receive it is the organization's own job once a Claude Enterprise Primary Owner has applied the HIPAA configuration to Claude Code (local mode) and Cowork (local mode). The reason is that one check is missing for as long as that configuration stays in place: security scanning for skills and plugins is unavailable under it.